Lena is a site reliability engineer with access to many AWS accounts, production included. She created a profile for one narrow role on a Linux development server and wonders whether Claude's shell commands there are limited to that role. She uses an SSH remote session in Claude Desktop on third-party (3P) 20.12914.0 or later, where Claude Code runs on a Linux or macOS host and signs in with credentials kept on it.

The profile is not such a limit. Commands that Claude runs on the host can use the same credentials as the sign-in. An IAM Identity Center sign-in gives access to every AWS account and role that is assigned to the user, not only to the role in the profile. Google works similarly: a gcloud sign-in carries all of the user's Google Cloud permissions. Lena should review her full assignments before signing in on that server.